**`workspace_created_incomplete`: next step?**

*Claude Admin API, workspace create, Enterprise Frontier Safeguards beta. I know not to resend it. What do I do with the half-finished workspace?*

Read the message in the response and do what it says. Usually it tells you to update the workspace that now exists, and you find that workspace's ID in `error.details.workspace_id`.

Check one thing before you send the update. For an organization that has Legacy Zero Data Retention (ZDR), a message that says to update the workspace calls for a different action: archive the workspace named in the response, then create a new one. You're right to hold back the resend, because the first request already created the workspace and an identical create would add a second.